**A teammate says our legal research tool stops being promptable once we put firm instructions ahead of each user's message. True?**

Your teammate is mistaken. On Claude Platform, a system prompt alone doesn't make an offering non-promptable. If end customers, meaning your own customers, can type their own requests, their instructions count as open-ended even when your product adds a system prompt. Covering a single field doesn't change the result either: a legal research assistant remains promptable if people ask in their own words and get Claude's answers as written.

Non-promptable status requires guardrails in the product that enforce a limit on the instructions, the output, or both. While the tool is promptable, each end customer has to be eligible for Enterprise Frontier Safeguards (EFS) when you first serve them with EFS.